**Q: I'm the one signing off on changes while Claude works through single-agent-loop-kit. After it converts a subagent into a tool, what should its report show me?**

The check-in that closes step 4 of the skill in Anthropic's single-agent-loop-kit follows the layout in `SKILL.md` and has Found, Recommend and Need parts. Found, the evidence part, should contain:

- the comparison table for the eval variants
- every task that changed, with its cause from the trace
- anything that was skipped
- any task whose route changed
- what was edited in the main agent's prompt

Recommend then gives the suggested action with its reason and the next worklist item, and Need asks you a single question about keeping the change and going on. You make the decision.